The director of a regional food bank has a board member who thinks staff training on AI can wait a few years. She needs the case for starting now.

Anthropic made that case in its August 20, 2026 post on Claude Academy, its resource for learning to use AI. The company argued that as model intelligence continues to evolve, the need for everyone to understand how to use AI safely and effectively becomes more urgent. It said AI education helps people accomplish more and also helps them make informed decisions about how they want AI to show up in their communities and workplaces. According to Anthropic, learning to use AI helps individuals and organizations take advantage of potential benefits, such as reducing manual work, unlocking new ways of working, and upskilling in new areas, while mitigating some of the risk. The claim covers some of the risk, not all of it.